A teammate in a Claude Enterprise organization opens **Organization settings** in claude.ai and finds no **API** entry. Check two things. First, is the teammate the primary owner or an organization owner? A role that cannot create Compliance Access Keys is one explanation. Second, has the Compliance API been enabled for the organization? If not, go back and complete enablement. The same pair of checks applies when the page loads but key creation offers none of the compliance scopes.